**Authenticating a vault deletion on Google Cloud**

A Google access token, rather than an Anthropic API key, authenticates the curl example that deletes a vault on Google Cloud (Anthropic managed). The request to the beta Delete a Vault endpoint at `claude.googleapis.com` carries the token after the word `Bearer` in its `Authorization` header. Shell command substitution fills the token in at call time by running the `gcloud` command inside the header value:

```bash
-H "Authorization: Bearer $(gcloud auth application-default print-access-token)"
```